Claude Platform on AWS and Claude Models on Google Cloud (Anthropic managed) both have MCP tool search on by default when they serve as the provider for Claude Desktop on 3P (third-party deployments) with no custom base URL. MCP tool search loads the schemas of MCP tools on demand, so a session doesn't inline every schema into the context window. While it is on, sessions send experimental request headers and fields to the provider.